Two different key IDs show up in Diego's service notes, a month apart, and he cannot tell whether the second key replaced the first or is unrelated. As the on-call engineer for a payments integration, he has been guessing from the dates.

The Claude Compliance API records the replacement directly. When an in-memory signing key is rotated, the feed at `GET /v1/compliance/activities` logs `platform_signing_key_rotated`.

```
GET /v1/compliance/activities?activity_types[]=platform_signing_key_rotated
```

In that record, `old_signing_key_id` is the tagged ID of the expired old key and `new_signing_key_id` is the tagged ID of the newly created one. If Diego's two IDs appear in those fields, the second key succeeded the first. The `key_group_identifier` links old and new keys, and `algorithm` describes the new key, not the old one. This activity is defined for the rotation of in-memory signing keys.